A team behind a real-time multiplayer quiz game targets Node.js 24 in production, yet their coding agent's test runs report version 22. They consider fetching a newer runtime at the start of every job. In a Claude Managed Agents (beta) cloud sandbox, the container used by a `cloud` environment, both versions are already installed. Node.js 22 is the default, and it is what `node` runs.

Moving to 24 takes one line:

```bash
source use-node-24
node server.js
```

The switch applies to the current shell, so the team should have the agent run it in the same shell as the tests. Their choice of package manager needs no setup either, because npm, Yarn, pnpm and Bun all come pre-installed.